Settings and dashboards on one side, in-meeting features on the other: a single Zoom App can serve both at the same time, because it can run as two instances. The Zoom plugin's zoom-apps-sdk skill, published in the anthropics/knowledge-work-plugins repository, calls the one for settings and dashboards the main client instance and gives its running context as `inMainClient`. The one for in-meeting features is the meeting instance, whose running context is `inMeeting`.